# Troubleshooting: keep-alive requests cost more than the 1-hour cache on Claude Sonnet 5.5

**Symptom.** An agent on the Claude API uses the 5-minute prompt cache and sends keep-alive requests (small calls that refresh the cached prefix while the conversation is idle). Its sessions cost more than comparable sessions on the 1-hour cache.

**What to expect when it works.** In Anthropic's triage job on Claude Sonnet 5.5, keep-alive averaged 16% below the 1-hour setting when 5% of turns followed a pause, and 8% below it at 10%. Those pauses ran from 6 to 32 minutes.

**Cause 1: every turn follows a long pause.** With at least 6 minutes before each turn, the 1-hour setting was the cheaper one. Pricing the keep-alive sessions' own tokens at 1-hour rates put the excess at 7% for 6-minute waits, 9% to 10% for 20-minute waits, and 66% to 73% for 45-minute waits. Count the gaps between your requests, and use the 1-hour duration if this is your pattern.

**Cause 2: some keep-alive requests timed out.** A missed refresh allows the entry to expire, and the next turn writes the prefix again. One measured session lost only 2 of its 39 keep-alive requests. It wrote 214,000 tokens to the cache, where the other two runs wrote 80,000 to 85,000, and it ended 38% above the 1-hour session of the same run. Look for timeouts in your logs and for unusually large cache writes in the responses' `usage` fields.

**Cause 3: the gap is noise.** Without pauses, a keep-alive setup sends nothing extra and is equivalent to the plain 5-minute setting. Even so, those two differed by up to 23% inside one Claude Sonnet 5.5 run. A few percentage points in an average of three sessions do not establish that either setting is cheaper.